A graduate student maintains the analysis code for her research group. She has heard that Claude Code can measure how well its review command handles a project's earlier bugs, and she wants to know the first step and where to take it.

The command is `/eval-builder`, in beta in Claude Code as of December 14, 2026. To start, she runs it at the repository root, the top-level directory of the project:

```
/eval-builder
```

From there, `/eval-builder` helps her build a test set from old pull requests that introduced bugs the group later fixed. It then runs `/code-review` on each of those pull requests as it was at merge time and reports which bugs would have been caught. The beta is for eligible Claude subscriptions, and both building the test set and running evals count toward her usage.